**Spotting a CDN or WAF block on Anthropic's traffic**

A content delivery network (CDN) or web application firewall (WAF) that sits in front of a Claude connector's MCP (Model Context Protocol) server can block requests coming from Anthropic. To check for this likely cause, a developer compares what the infrastructure logged with what the application itself produced. The telltale sign is a set of refusals that appear in infrastructure logs but didn't originate in the application, recorded as `403 Forbidden`.